"What did they actually change after the attackers found holes?" Hevin Cohen, who builds internal developer tools, asked this while reading about red-team work on Claude Code's auto mode, where a classifier reviews each tool call instead of the user. Anthropic says its engagement with Apollo Research, a UK-based AI safety startup, followed a standard find-fix-verify loop. In the find step, Apollo shared a set of attacks that had succeeded, together with recommendations for strengthening auto mode. For the fix, Anthropic hardened the classifier mainly by giving it more context about the environment it protects: repository visibility, git state, and data-handling rules about where secrets and confidential information can be accessed and shared. Verification came last, when Apollo re-tested the hardened classifier.